An instructional coach reviews a middle school handout with a vocabulary box at the top, an organizer on each task, and a note that the teacher may read the passage aloud. He counts three supports and suspects the page has too many.

By the counting method in the ELA rules of Anthropic's `k12-lesson-differentiation` skill, only the organizer counts. The skill's scaffold density cap allows 1–2 embedded scaffolds per task and sorts supports into three types:

- Embedded supports printed on every task (organizer, sentence support, annotation cue) count toward the cap.
- Header-level features (a vocabulary box, sentence supports at the top of the page) do not count.
- Teacher-side supports (read-aloud permission, conferring prompts, manipulatives) do not count.

The cap exists because too many supports pull attention toward navigating them and away from the text or writing. The handout sits at one embedded scaffold per task, within the limit.